A site reliability engineer is paged after an AI agent changes something overnight. He wants to be able to reconstruct what it did, and to check its future actions against team rules. The description of the Anthropic and Google Cloud webinar "Claude on Google Cloud: Monitoring and Securing Agents at Scale" credits Anthropic's Claude Agent SDK with features for both needs. For the record of activity, the SDK emits OpenTelemetry traces and audit events into Google Cloud Observability. For control, its hooks and permission layers let developers enforce policy on every tool call. The first feature speaks to tracing and auditing what an agent actually did, and the second to enforcing what it is allowed to do. The session teaches how both work and is offered on demand as a pre-recorded rebroadcast from June 24.